A veterinary clinic's records assistant, built on `claude-sonnet-5-5`, pays for a long block of PDF-handling instructions on every turn, even when the receptionist only asks about opening hours. Agent Skills remove that cost by loading in stages. A Skill is a directory whose `SKILL.md` file holds a name, a description and instructions.

Take a custom Skill called `pdf-processing`, which is separate from the pre-built `pdf` Skill. At startup the system prompt carries only its name and description, about 100 tokens. When a vet attaches a lab report and writes "Extract the text from this PDF and summarize it," Claude makes this call:

```
bash: cat pdf-processing/SKILL.md
```

The instructions enter the context window at that moment, and Claude follows them to finish the job. On the Claude API, the request lists the Skill in `container.skills` and includes the code execution tool.